The OpenRush plugin for Claude lists 24 tools on its marketplace page. Among them are `research_keywords`, `inspect_keyword`, `inspect_serp`, `inspect_domain`, `inspect_page`, `inspect_search_visibility` and `audit_site`. In the name `inspect_serp`, SERP is short for search engine results page. OpenRush itself is described as a plugin for SEO and competitor analysis with live search data, covering keyword research, rank tracking, gap analysis and site audits.